**No file diff for Bash commands on a network share**

Tomasz edits firmware sources stored on an SMB share that he mounts in WSL. He noticed that Claude Code no longer produced a file diff for the Bash commands it ran on that share, and he suspected a bug.

The behavior is deliberate. Claude Code 2.1.359 (January 5, 2027) changed Bash commands to skip the file diff on SMB (`cifs`) mounts on Linux and WSL. On those mounts the diff could make `mv` or `git gc` fail and lose files.

If Tomasz wants the diff anyway, he sets `bashEditDiffEnabled` to true:

```json
{
  "bashEditDiffEnabled": true
}
```

That keeps the diff on his `cifs` mount, which is the condition under which `mv` or `git gc` could fail and lose files.